Claude Haiku 5.5 is priced from $0.10 per million input tokens and $0.50 per million output tokens. It has a 1M-token context window and a 128K-token max output on the synchronous Messages API. The model supports adaptive thinking, in which it decides how much to think, steered by the effort parameter. Effort defaults to `medium` for Claude Haiku 5.5 on the Claude API, and its reliable knowledge cutoff is June 2026.